`BetaCompactionBlock` values show up in `resp.Content` when a Go program uses compaction, a beta Claude API feature reached through `client.Beta.Messages.New`. The block's summary text can hold secrets, so it should be neither shown nor logged. With the Anthropic Go SDK, the safe check assigns the block itself to the blank identifier `_` and keeps only the boolean `ok`:

```go
for _, block := range resp.Content {
    if _, ok := block.AsAny().(anthropic.BetaCompactionBlock); ok {
        fmt.Println("compaction block")
    }
}
```

The loop prints a fixed label, and none of the summary reaches the output.